**Why would the Claude API return a 400 when I try to delete a user profile that definitely exists?**

Check whether the profile is attached to a workspace. While a user profile (your record for one end customer) is attached to a workspace, `DELETE /v1/user_profiles/{id}` is refused with a `400`. Every workspace that has the profile attached must be archived before the delete can proceed.

You can archive a workspace through the Admin API, which needs admin access, or in the Claude Console. Archiving is permanent and stops all requests through the workspace, so retrieve what you need from it beforehand.